A bookkeeper at a company that holds crypto assets spends her afternoons moving between a block explorer and her accounting ledger, and she wonders whether her coding assistant could take on some of that work. The TRES Finance plugin is aimed at this kind of job. It lives in the folder `tres-finance-plugin` of the GitHub repository anthropics/claude-plugins-community, and its README calls it the official TRES Finance plugin for Claude Code. According to that README, it covers three areas: blockchain accounting workflows, ledger management and transaction analysis. The plugin is organized as a set of skills, each in its own directory. Examples include `tres-explorer-tx-to-ledger`, which turns an explorer transaction into a ledger entry, `tres-recon-gaps` for resolving reconciliation gaps, and `tres-export-3rd-party-contacts`, which exports unidentified counterparties to an XLSX file.